# Decision guide: user OAuth or S2S OAuth for Zoom Whiteboard MCP

Zoom's Whiteboard MCP (Model Context Protocol) server needs an OAuth token. The `zoom-mcp/whiteboard` skill, part of the partner-built Zoom plugin in anthropics/knowledge-work-plugins, describes how two kinds of token behave with it: a user OAuth token and an S2S (server-to-server) OAuth token.

**What each has been shown to do, according to the skill**

- User OAuth with Whiteboard scopes is the verified working path for the tools `list_whiteboards` and `get_a_whiteboard`.
- S2S OAuth can reach the Whiteboard MCP gateway and complete `tools/list`. That result does not settle whether tools will run. Tool execution has to be validated separately for your app and its Whiteboard scopes.

**How to choose**

1. Ask whether you have already proven that your S2S app can mint a token and execute tools with the required Whiteboard scopes.
2. If you have not, begin with user OAuth. This is the skill's practical rule.
3. If you have, the rule's exception applies, and the skill no longer directs you to start with user OAuth.

**Scopes to know**

A scope is a named permission attached to an OAuth token. Whiteboard MCP has two read scopes:

- `whiteboard:read:list_whiteboards`
- `whiteboard:read:whiteboard`

The gateway additionally advertises write-capable Whiteboard metadata under the scope `whiteboard:write:whiteboard`. The skill's statement about a verified path names only `list_whiteboards` and `get_a_whiteboard`.